**Q: I put "500" as my Claude Managed Agents session budget, meaning five hundred dollars, ahead of a large workflow run. Good? And does it even cover background runs?**

The amount is in cents, so "500" is $5. Five hundred dollars would be "50000".

The budget does cover background work. A session budget caps the session's spend with its workflow runs included. A workflow run is the server's background execution of a program that the agent wrote to run many agents, and every agent in that run uses tokens. For that reason, set a session budget on sessions whose agent can start runs. Under the `multiagent_20261001` type, workflows are enabled by default. Multiagent orchestration is in beta, and that type is not available on Amazon Bedrock.